The Claude organization's audit log, which is read through the Compliance API, records administrative changes to Claude Tag (Claude working in a team's Slack channels). Its entries cover workspace disconnects, scope removals, and what channel managers change. It does not record the tasks Claude Tag performs. Those are found in places such as the Slack thread, the work itself, and each connected tool's own log.